**CLI or pytest for a Claude eval runner?**

*We're adding an eval for our Claude-powered app, meaning code that runs test inputs through it and grades the outputs. Is there a required format? CLI, pytest, something else?*

No particular format is required. Look at how your repository already does things and match it. If you have a `scripts/` directory full of Click CLIs, write the eval runner as one more Click CLI. If everything in the project is pytest, make the eval a pytest. Whichever form you pick, keep the runner simple and written in the idiom your codebase already uses, so it fits beside the rest of the code.